**Q: Do I glue the new stream onto the partial text I kept from the paused request, or does the API resend it?**

The API resends it. With Resumable Messages (beta header `resumption-2026-10-08`), the stream of a resuming request sends the incomplete block again from its start, and it marks the repeated output with `replayed: true`. You never join two parts of a block.

Treat your block builder and your display differently:

- **Block builder:** use every delta of the resumed stream, whether or not it's marked as replayed. Skipping the replayed output would remove the block's beginning.
- **Display:** skip output that the user has already seen, using the flag to recognize it.

If the paused text ended at "An ind", the resumed stream starts that block over, so the screen should add only what follows.